**Q: My manager heard we can speed up Claude Fable 5.2's output for free by flipping some option. True?**

Half true. The option exists and is called fast mode: it gives you faster output from Claude Fable 5.2 (`claude-fable-5-2`) in Messages API requests. It isn't free, though, because fast mode is charged at premium pricing. The model's base prices are $8 per million input tokens and $40 per million output tokens, and you shouldn't use those figures to budget fast mode traffic. Check the Fast mode page in the Claude Platform docs before you promise your manager either a speedup or a cost, and note that the stated scope is Messages API requests.